**400 error after sending a tool result that's still running**

*My agent returns a `tool_result` with `status` set to `running` and plans to send the real result later. One Claude model rejects the request with a 400. How do I know in advance which models allow this?*

That pattern belongs to async tools, and the Claude API's beta Models API reports support per model. Call `GET /v1/models` and read `capabilities.async_tools.supported` on the model's entry.

Async tools cover three things: the `wait_20261101` tool, a `tool_result` whose `status` is `running`, and later results for the same tool call. If `supported` is false, a request using any one of the three gets a 400 from that model. Pick a model whose entry looks like this:

```json
"async_tools": {
  "supported": true
}
```